A developer has a callback that pushes Claude to keep working whenever it tries to finish a migration job. He wants it to push only once, so he maintains his own counter of earlier nudges.

The Python Agent SDK (`claude-agent-sdk`) gives him that state already. A `Stop` hook is a callback called when execution is stopping, and its input is a `StopHookInput`. The `stop_hook_active` field, a `bool`, is `True` when Claude is already continuing because of a stop hook. It is a required field, so it can be indexed directly:

```python
def should_nudge(hook_input):
    return not hook_input["stop_hook_active"]
```

His callback passes its input to this helper and asks for more work only when the helper returns `True`. When `stop_hook_active` is `True`, a stop hook has already caused the current continuation, and his callback leaves the stop alone.